Voice mode, Claude's beta feature for spoken conversations, stays active on the web and in Claude Desktop until the user ends it. Claude does not leave voice mode after giving one response. To exit, the user clicks the "Stop" button, which sits in the lower right corner of the chat window.